**A half-finished connection class that won't instantiate**

Diego is wiring his Python agent to a remote Claude process. He wrote methods for opening, sending and closing, but Python refuses to create the object and complains about unimplemented abstract methods.

A custom `Transport` in the Python Agent SDK must implement all six. `connect()` prepares for communication, `write(data)` sends raw data (JSON plus a newline), and `close()` shuts the connection and cleans up resources. `end_input()` closes the input stream, such as stdin for subprocess transports. Those four are async. `read_messages()` returns an async iterator that yields parsed JSON messages, and `is_ready()` returns `True` if the transport can send and receive. Because `Transport` is a low-level internal API, the interface may change in future releases and his class would need updating.

```python
from collections.abc import AsyncIterator
from typing import Any
from claude_agent_sdk import Transport


class RemoteTransport(Transport):
    async def connect(self) -> None: ...
    async def write(self, data: str) -> None: ...
    def read_messages(self) -> AsyncIterator[dict[str, Any]]: ...
    async def close(self) -> None: ...
    def is_ready(self) -> bool: ...
    async def end_input(self) -> None: ...
```